An executive assistant on a deal team is checking the top of a draft letter before it goes to the companies that might buy a client's business. She wants to know what must appear above the first paragraph and whom the letter should name as recipient.

For an initial process letter, or for instructions on the first-round indication of interest (IOI), the answer is in step 2 of the process-letter skill. That skill belongs to the Investment Banking plugin in Anthropic's anthropics/financial-services repository and drafts correspondence for sell-side M&A processes. Its header carries the date, the deal code name and the marking "Confidential". The letter is addressed to the prospective buyer. Her check therefore has four items: date, code name, the "Confidential" marking and the buyer as addressee. The body then opens with an Introduction covering the opportunity and the seller's objectives.